**I'm writing error handling for the Claude API call that sets workspace rate limits. Is there a specific error code to watch for, and where in the response do I read it?**

There is one: `sandbox_egress_restricted`, which comes with HTTP status 403. You'll find it in the response body at `error.details.error_code`.

That code applies to Set Workspace Rate Limits, `POST /v1/organizations/workspaces/{workspace_id}/rate_limits/{rate_limit_id}`, in the beta organization API. The endpoint can also return the general HTTP errors that any Claude API method can return, so your handler should cover those too. When a 403 arrives, read `error.details.error_code` to see whether it holds `sandbox_egress_restricted`.